**Questions and answers: reading Claude projects through the Compliance API**

These answers apply to Claude Enterprise organizations that read projects (bundles of chats, instructions, and attachments) with a Compliance Access Key.

*My chat pagination code fails on projects. Why?*
Chats and the Activity Feed page with `first_id`/`last_id` cursors. The project and attachment lists return an opaque `next_page` token that goes into the `page` query parameter. Stop only when `has_more` is `false`, since short and empty pages can occur earlier.

*What order should I expect?*
Projects come by ascending creation date. Attachments come by ascending `created_at`, then by `id` when timestamps match. Projects in the new projects experience, where Claude works in remote sessions, sort attachments by file path.

*Where are the tags?*
They are in the `tags` object of Get project details, and List projects leaves them out. Expect `{}` and never `null` for a deleted project or an ineligible organization. A 503 error results when the tags can't be read.

*A tag changed but `updated_at` didn't. Is that a bug?*
No, tag edits might not move it. Follow `claude_project_tags_updated` in the Activity Feed, which gives the changed tag key IDs without key text or values.

*Why does a project file show no Microsoft Purview sensitivity label?*
In file metadata and chat messages, the beta `purview_sensitivity_labels` field is always `null` or absent for project files. The Activity Feed might have the label.

*Will the feed give the label's name?*
It won't. `label_name`, the name stored in the file, can come from file metadata and chat messages only. Uploads before December 9, 2026, lack it, as do some newer files.